**Q: Our customer followed our link and is looking for a zero data retention form in Anthropic's portal. They only want ZDR, so which application do they fill in?**

They fill in the Enterprise Frontier Safeguards application. It's under **Programs** in the Verification Portal at portal.anthropic.com. On Claude Platform, end customers who apply to Anthropic for zero data retention (ZDR) from a vendor's enrollment link use that application even when ZDR is all they need. The name can make a customer think they are in the wrong place, so it helps to tell them which application to open when you send the link.